A maintainer has a deploy script that prints animated progress bars. She wants plain output when Claude Code runs the script, and she has been guessing by inspecting parent process names.

Claude Code sets `CLAUDECODE` to `1` in the subprocesses it spawns: Bash and PowerShell tools, tmux sessions, hook commands, status line commands and stdio MCP server subprocesses. Her script can test for it:

```bash
if [ "$CLAUDECODE" = "1" ]; then
  echo "plain output"
fi
```

IDE extensions also set the variable in their integrated terminals, so the check passes there too. `CLAUDECODE` also can't separate a tool call from an MCP server. To check whether the current process was spawned directly by a tool call or hook, rather than inside a stdio MCP server that Claude Code started, she should use `CLAUDE_CODE_CHILD_SESSION` instead.